**`in one call, so a Write could lose`**

This fragment is part of a Claude Code error message involving the Write tool, and it warns of a possible loss. Two fixes are available. Ask Claude to read the whole file in one Read call, or ask Claude to use the Edit tool. Read, Write and Edit are the names of Claude Code's file tools. Either option is a request that you make to Claude in the conversation.